**What ownership and marketplace rules decide whether a plugin is eligible for a Claude Tag Bundle?**

For the beta Claude Tag API, which only Claude Enterprise organizations can use, the plugin must be owned by your organization or published by Anthropic. A member's own plugin can't be added. Content scanning must not be withholding the plugin either. When it comes from a marketplace that Anthropic publishes, your organization must not have hidden that marketplace, and some such plugins also need the marketplace added or the plugin approved in claude.ai first. Missing any of these returns `400` with `plugin_not_available`. Other conditions apply too, covering installation settings and whether skills are turned off.